**Keeping the Deprecated marker in view for MCP SDK consumers**

One proposed way to stop people from updating a Model Context Protocol SDK straight past a deprecation is to have Tier 1 SDKs support more than the newest revision. Under the idea, they would cover all revisions that were released as Current during a trailing period no shorter than twelve months, matching the minimum deprecation period. The suggestion comes from the open questions of SEP-2596 (Specification Feature Lifecycle and Deprecation Policy, created 2026-04-17). It is not a requirement of that policy, which pointed to a SEP-1730 tiering amendment as the place to decide it.